With no library to select the key, an app verifies Sign in with Claude (beta) ID token signatures itself. It needs the one key matching the token header's `kid` (which key signed it) and `alg` (which algorithm), and it uses that key in a cryptography library to verify the signature. Checking the token's claims follows a passing signature. The candidate keys come from the `jwks_uri` listed in the discovery document.